The admin and owner roles in an end customer's Anthropic organization are the only ones allowed to link a Claude Platform user profile in the Verification Portal. Address the enrollment link to someone holding one of them. A person without either role who opens it gets **Admin access needed** and can't complete the link. They can switch to an organization in which they are an admin or owner. Otherwise, tell the end customer that an admin or owner of their organization must open the link.